**I'm new to multi-agent setups. With the KYC Screener template from `anthropics/financial-services`, I figured every part of the agent reads the customer's onboarding paperwork. Is that how it works?**

No, just one part reads it. The KYC Screener managed-agent template treats onboarding documents as untrusted input and separates the work into three isolated tiers: `doc-reader`, then `rules-engine` together with the Orchestrator, and finally `escalator`. Of those three, `doc-reader` alone touches the untrusted documents. The `rules-engine` / Orchestrator tier and the `escalator` tier never handle them. Each tier also gets its own set of tools and connectors, so `doc-reader` holds neither the screening connector nor the write tools, which belong to the other two tiers.